Hundreds of equipment manuals sit on a shared drive at the factory where Ingrid is the only developer. Technicians want to ask questions about them, and she has been copying the relevant pages into prompts for Claude by hand.

The module to study is "RAG and Agentic Search" in the Claude Academy course "Building with the Claude API". RAG stands for Retrieval Augmented Generation. The module has seven lessons: Introducing Retrieval Augmented Generation, Text chunking strategies, Text embeddings, The full RAG flow, Implementing the RAG flow, BM25 lexical search and A Multi-Index RAG pipeline. The chunking lesson bears on how to split her long manuals, and Implementing the RAG flow is where the course turns to building. The module sits between "Tool use with Claude" and "Features of Claude" at academy.claude.com.